Unique matching is the rule an application enforces for `str_replace`, a command of the Claude API's text editor tool (`str_replace_based_edit_tool`). The command needs an exact match for the text being replaced. Your application should confirm that `old_str` occurs exactly once, and otherwise return an appropriate error message. The tool input below adds a missing colon, provided its `old_str` matches one location:

```json
{
  "command": "str_replace",
  "path": "primes.py",
  "old_str": "    for num in range(2, limit + 1)",
  "new_str": "    for num in range(2, limit + 1):"
}
```